**My batch job runs on a host with SPIRE Agent, and our OIDC Discovery Provider is up. Is the job ready to call Claude as is?**

Not until three SPIRE-side items are in place. With the OIDC Discovery Provider already running, Workload Identity Federation to the Claude API requires:

- **A registration entry** in SPIRE for the workload that calls the Claude API, in this case your batch job.
- **A way to fetch a JWT-SVID** (SPIRE's signed JWT identity) with the Anthropic audience, `https://api.anthropic.com`.
- **A `jwt_issuer`** on SPIRE Server that matches the discovery URL.

Those cover SPIRE only. Anthropic's side still needs the discovery URL registered as a federation issuer and a federation rule matching the job's SPIFFE ID.